**Q: The Description and Discernment lesson mentions a "Performance" layer. I assume that's how well the AI performs, or maybe how my work does with an audience?**

Neither reading fits. In the Description and Discernment lesson of Claude Academy's "AI Fluency for Creative Work" course, Performance means your behavior as a working creator. It is one of three layers of a creative practice, alongside Product and Process, and it corresponds to how you work. The lesson singles out Performance as the layer most affected by AI over time. Like the other two layers, it runs its own loop: you describe how you work, and then you turn that description into explicit standards to evaluate against.